The night before a marathon, the organizers need their course-guide agent to finish whatever it costs, but it has stopped at the spending ceiling set weeks ago. Their Python dashboard also has to show that the ceiling is gone.

On Claude Managed Agents (beta), one Python SDK call removes the session budget:

```python
unbudgeted_session = client.beta.sessions.update(session.id, budget=None)
print(unbudgeted_session.budget)  # None
```

The returned session's `budget` is `None`, and the work that the budget paused resumes without another request from the client. The update produces a `session.updated` event whose `budget` is `null`, which the dashboard can use as its signal. Removal is for good: this session cannot be given a new budget afterward. If the organizers want any cap to remain, they should raise `max_list_cost` in the update and not pass `None`.